**MCP server, CLI and agent components**

MCP server, CLI and agent are among the components that a Claude Enterprise plugin, a package extending Claude for an organization's members, may contain. The MCP server (Model Context Protocol) connects Claude to tools and data in another system. The CLI is a command-line program that the plugin lets Claude run. The agent is a helper assistant that has its own instructions, and Claude can hand it part of a task.